To keep payloads tidy, a plumbing-parts distributor's sales bot posts only the newest message when it hands query rows back to Claude's waiting script. Programmatic tool calling on the Claude API (Claude's code calling tools from a code execution container, version `code_execution_20260120` or later) needs the full conversation history on that continuation.

In the Python SDK, `messages` holds the original request, the paused assistant turn with its `text`, `server_tool_use` and `tool_use` blocks, and the result:

```python
messages = [
    {"role": "user", "content": "Identify our top 5 customers by revenue"},
    {"role": "assistant", "content": [
        {"type": "text", "text": "I'll query the purchase history."},
        {"type": "server_tool_use", "id": "srvtoolu_abc123",
         "name": "code_execution", "input": {"code": "..."}},
        {"type": "tool_use", "id": "toolu_def456", "name": "query_database",
         "input": {"sql": "<sql>"},
         "caller": {"type": "code_execution_20260120",
                    "tool_id": "srvtoolu_abc123"}},
    ]},
    {"role": "user", "content": [
        {"type": "tool_result", "tool_use_id": "toolu_def456",
         "content": '[{"customer_id": "C1", "revenue": 45000}]'},
    ]},
]
```

The replayed `tool_use` block keeps its `caller`, with both `type` and `tool_id`.